**`cma-values.yaml`: the closed form of `egress`**

`cma-values.yaml` holds the sandbox chart's values for self-hosted Claude Managed Agents on Kubernetes, and its `egress` block sets what sandboxes can reach. The version below blocks internet access. It replaces the entire existing block rather than being merged into it, and `10.96.0.20` is a placeholder for your own server's IP address.

```yaml
egress:
  mode: closed
  closed:
    hosts:
      - name: cma-server.cma-server.svc
        address: 10.96.0.20   # your server's address
  cmaServer:
    pods:
      namespace: cma-server
      matchLabels:
        anthropic.com/role: server
    port: 8400
```

Applying it to an existing install permanently deletes every session's `/workspace` files, so copy what you need first.